**Q: When I pitch a project, I've always assumed that mentioning the risks weakens my case and that the ideal plan has none. Does Anthropic's bio-research plugin agree?**

It disagrees on both counts. The plugin's risk assessment skill, under the principle "Be Candid About Risk," holds that acknowledging risk when you present an idea makes your case more convincing, not less. A second principle, "No Risk, No Interest," rejects zero risk as the target. In the skill's words, the goal is "understood, quantified, manageable risk." Its overview gives a reason: risk-free projects tend to be incremental. The skill's advice, then, is to name the uncertain assumptions openly and put numbers on them.